**Triage First, Then Specialists: How the Zoom Plugin Routes Work**

The Zoom plugin is a partner-built Claude plugin in the anthropics/knowledge-work-plugins GitHub repository, meant for planning, building and debugging Zoom integrations. Among its reference files is one titled "Interview Answer: Routing with zoom-general", which gives a short account of how the plugin's skills divide up a request.

Its central instruction is that the `zoom-general` skill acts as the triage layer, meaning the place where a request is sorted before any building starts. Implementation is then handed to specialized skills, each of which covers one area of Zoom development.

Triage starts with classification. Inside `zoom-general`, the query is classified along three lines: product intent, platform and integration pattern. Routing comes second, and the reference asks for the minimum set of specialized skills, so a request goes only to the skills that it needs.

Once the skills are chosen, they run in a fixed order:

```
zoom-general -> auth -> core product -> events/media
```

Triage leads, authentication follows, the core product work comes third, and event delivery or media handling closes the chain.

The interview answer is a short version of the routing approach. For the canonical routing guidance and the handoff structure, it links to a separate document, the Query Routing Playbook, whose file name is `query-routing-playbook.md`.